**Q: What's a vault, and why does it keep coming up when people attach MCP servers to Claude Managed Agents?**

A vault is where the credentials for those servers come from. In Managed Agents, the setup for Model Context Protocol (MCP) servers is split in two. You declare the servers on the agent itself. Each session then supplies the credentials by referencing a vault, so secrets stay out of the agent definition.

The Messages API handles this differently. There, the MCP connector (beta) expects `mcp_servers` and a matching `mcp_toolset` in `tools` on each request. When you move to Managed Agents, the per-request server list gives way to a declaration on the agent plus a vault reference per session.